"Confirm Event/State Handling", step 4 of the Zoom plugin's Video SDK Web runbook, gives three instructions for a Zoom Video SDK Web app. Participant state should be keyed by user/session IDs. Subscribe and unsubscribe transitions should be reconciled for video, audio and share streams. Reconnect events and device-change events should be treated as first-class state transitions. The Zoom plugin is a partner-built Claude plugin in Anthropic's knowledge-work-plugins repository.